Dedicated nodes are a requirement when self-hosted Claude Managed Agents runs sandboxes under the standard container runtime, `runc`. If a cluster also hosts, say, a web service, its pods belong on different nodes, because sandbox nodes run sandboxes alone. An operator reserves a node by giving it two markers. One is the label `cma.anthropic.com/sandbox-node=true`. The other, which keeps other pods off the node, is the taint `cma.anthropic.com/sandbox-node=true:NoSchedule`.